Has your company accepted the terms for Enterprise Frontier Safeguards, the Claude Platform beta? Does the organization have Cyber Verification Program access, or zero data retention in any form? Each of these is an example of a case where reclassifying the organization from **Internal use** (team only) to **Customer use** (outside people use the product or service) isn't handled in the Verification Portal. The list is made of examples, so other cases may be routed the same way. For these switches, the request goes to Anthropic support.